**Briefing: Get Activity Summaries in the Claude API (beta)**

The Claude API includes a beta endpoint named "Get Activity Summaries." It returns summaries of activity across a whole organization, covering a date range. The request line is:

```
GET /v1/organizations/analytics/summaries
```

Four properties define the endpoint.

*Method.* It is called with the HTTP method `GET`, the method used to retrieve data from a server.

*Scope.* The summaries are organization-wide. They describe activity at the level of the organization as a whole.

*Time period.* Results are bounded by a date range, meaning a span of calendar dates. The official one-line description reads: "Get organization-wide activity summaries for a date range."

*Status.* The endpoint belongs to the beta part of the Claude API reference. Its page, titled "Summaries," is published at `https://platform.claude.com/docs/en/api/beta/organization/analytics/summaries`, under the beta, organization and analytics levels of the documentation.

One spelling difference matters when copying addresses. The documentation URL uses the singular word `organization`, while the request path uses the plural `organizations`. The request path also begins with `/v1` and does not contain the word `beta`, even though the endpoint is documented as a beta feature.